**Why Google refuses table changes and load jobs from Claude Tag**

If Claude, working through the Claude Tag BigQuery connector, makes a BigQuery API call to create a table, delete one or run a load job, Google rejects it. Queries are a different case: they execute with the permissions of the service account's roles, which means the roles granted on datasets determine a query's reach. The refusals come from the access tokens derived from the connector's key, which hold a single Google scope, `cloud-platform.read-only`.